To enforce Claude Code policy through a file on a mixed fleet of developer machines, IT needs a different directory for each operating system. Windows machines use `C:\Program Files\ClaudeCode\`, Linux machines use `/etc/claude-code/`, and Macs use `/Library/Application Support/ClaudeCode/`. This device-level delivery is called endpoint-managed settings, and the file should be locked down with OS-level permissions so users can't edit it. On all three systems the file placed in that directory has the same name, `managed-settings.json`.